**`resultType` in an MCP `prompts/list` result**

`resultType` is a string field in the result of a `prompts/list` request in the Model Context Protocol (MCP) specification, version 2026-07-28. It indicates the type of the result, so that the client can determine how to parse the result object. Servers that implement this protocol version MUST include it. One backward-compatibility rule applies: a server on an earlier protocol version does not send `resultType`, and a client that receives such a result MUST treat the absent field as `"complete"`.

```json
"resultType": "complete"
```